Asking `claude-opus-5-6` a question from Rust takes a client, a set of params and one awaited call. With the beta Claude API Rust SDK, `main` is async under `#[tokio::main]` and returns `anthropic::Result<()>`:

```rust
use anthropic::Client;
use anthropic::types::messages::{MessageCreateParams, MessageParam};

#[tokio::main]
async fn main() -> anthropic::Result<()> {
    let client = Client::from_env()?;
    let params = MessageCreateParams::new(
        "claude-opus-5-6",
        [MessageParam::user("What is the capital of France?")],
        16000,
    );
    let message = client.messages().create(&params).await?;
    println!("{}", message.text());
    Ok(())
}
```

The number 16000 is `max_tokens`. It comes last, after the model and the messages, in `MessageCreateParams::new`.